**Progress notifications in MCP**

Progress notifications, informally called progress updates, are short messages that an MCP tool sends to say how far along it is. In Claude Code they prevent a timeout: a long-running tool that keeps sending them until its work is done keeps Claude Code waiting for the result. The Claude app is different. It limits the total time of a tool call, to four minutes for a remote MCP server on the web and desktop, so progress notifications alone don't keep a long call running there.